**Q: I know Claude Managed Agents keeps credentials away from the agent. Am I right that Claude Duet takes the same approach?**

You are. Anthropic says Claude Duet keeps credentials separate from the agent in the same way as Claude Managed Agents, its infrastructure that businesses use to run agents in production. Claude Duet is designed not to see the passwords you enter in its sign-in form, your browser cookies, or the sign-in tokens for your connected apps, and it can't save them to its memory. Those items pass through separate machines that the model can't access. The approvals and safety checks that govern what Claude Duet does run on those separate machines too.